The particular strengths of Claude Opus 4.8 fall in these areas:

- long-horizon agentic work
- knowledge work
- vision
- memory tasks

Alongside those strengths, the model performs well on existing Claude Opus 4.7 prompts without changes. Behaviors that often need tuning on Claude Opus 4.8 include response verbosity, effort calibration and tool use triggering.